`ghe_configuration_id` is an optional, nullable number in a `github_access` entry of the Compliance API activity `ccr_agent_proxy_profile_created`, the record of a new Claude Code agent proxy profile. It identifies the GitHub host configuration that the entry's GitHub App installation belongs to. The field distinguishes installations that have the same numeric installation ID across github.com and GitHub Enterprise Server hosts. For github.com installations it is absent.